**Am I right that every deadline report from the ip-legal portfolio skill comes with a disclaimer at the bottom?**

Yes. The portfolio skill, in the ip-legal plugin of Anthropic's claude-for-legal repository, tells Claude to close each deadline report with this caveat line: "Computed from portfolio register. Verify each deadline against the USPTO/WIPO/registry of record before filing or paying."

There is a required element at the top as well. Claude is told to prepend the work-product header defined in the Outputs section of the plugin's configuration file:

```
~/.claude/plugins/config/claude-for-legal/ip-legal/CLAUDE.md
```

A report from `/ip-legal:portfolio --report` therefore opens with that header and ends with the verification caveat.